"Keep it boring" is the heading for the style rules in Anthropic's Claude for Legal dashboard template. The color palette is red, orange, yellow and green for severity, gray for neutral and blue for status, with nothing else permitted. Animations, frameworks and external fonts are banned. The template's stated reason for that ban is that "A dashboard that breaks offline is a dashboard that breaks."